**I drive Claude Code headlessly. What does it take for long MCP calls to become MCP tasks with no interactive terminal?**

Outside the cloud, the session must be an Agent SDK session or a `claude -p` run that reads `--input-format stream-json`. Three environment variables then matter: `CLAUDE_AUTO_BACKGROUND_TASKS` must be `1`, `CLAUDE_CODE_DISABLE_MCP_TASK_BACKGROUND` must not be `1`, and `CLAUDE_CODE_MCP_AUTO_BACKGROUND_MS` must not be `0`. For example, on macOS, Linux or WSL:

```bash
CLAUDE_AUTO_BACKGROUND_TASKS=1 claude -p --input-format stream-json
```

To receive the result of the task (a long job the MCP server runs itself), hold the session's input open until it ends. The other conditions still apply, and with feature-flag fetching off, MCP tasks need an interactive terminal session.